Text from fetched web pages takes up tokens in the context, and the Claude Messages API lets a developer cap that amount. The cap is only approximate, and binary content, PDFs for example, falls outside it. Its value must be 1 or more. On the web fetch tool `WebFetchTool20250910`, the option is called `max_content_tokens`, and the example sets it to 1000.

```json
{
  "type": "web_fetch_20250910",
  "name": "web_fetch",
  "max_content_tokens": 1000
}
```